**Error codes of Upload File (`POST /v1/files`)**

Upload File, a beta Files method of the Claude API, has five error codes of its own. Each is a value of `error.details.error_code` in the response body, and each arrives with HTTP status 400:

- `claude_code_key_creator_not_member`
- `cmek_key_disabled`
- `cmek_key_network_blocked`
- `organization_on_hold`
- `storage_quota_exceeded`

The general HTTP errors of the API can occur on this method as well.